A log-triage tool for on-call engineers asks the Claude API to explain stack traces. Its eval's grader, the function that scores each answer, sometimes threw exceptions while parsing, so the developer wrapped it in a catch-all that returns zero. Runs now finish cleanly, but one prompt variant looks oddly weak.

The catch-all converts grader faults into wrong answers. When a grader crashes on a model's output, nothing has been learned about whether that output was right, and a zero blames the model for a bug in the scoring code.

Log such rows as `status: error`, kept apart from rows where the grader ran and judged the answer wrong. Then repair the grader itself, which must not truncate, time out or crash, even on the longest output that a model might produce.